# How to connect Claude Code to a running IDE from an external terminal

By default, starting Claude Code in an external terminal, meaning one outside the editor, doesn't connect it to an IDE that is already running. The Boolean key `autoConnectIde`, which defaults to `false`, changes that.

**Option 1: use `/config`.** Start Claude Code outside a VS Code or JetBrains terminal, run `/config`, and turn on **Auto-connect to IDE (external terminal)**. The entry appears when Claude Code runs outside those editors' terminals.

**Option 2: edit the file by hand.** Add the key to `~/.claude.json`:

```json
{
  "autoConnectIde": true
}
```

The location matters. `autoConnectIde` belongs to the global config keys, a short group that Claude Code keeps in `~/.claude.json` rather than in a settings file. Claude Code ignores these keys anywhere else, `settings.json` included. Claude Code and `/config` write most of them automatically, and hand edits also work.

**What each value does**

- `true`: Claude Code connects to a running IDE automatically when started from an external terminal.
- `false`: no automatic connection happens from an external terminal. Claude Code still connects when it runs inside a VS Code or JetBrains terminal, or when started with `--ide`.

**Change it for one session.** `CLAUDE_CODE_AUTO_CONNECT_IDE` takes precedence over the saved key for a single session. It works in either direction, so it can enable the connection when the key is `false` or prevent it when the key is `true`.